Mei is the only developer at a small analytics startup. Instead of writing a gateway from scratch, she deployed Anthropic's example project, but registering it for Claude fails because it refuses both test tokens.

She is running the sample gateway for Claude Tag, published at github.com/anthropics/claude-tag-wif-gateway-sample. The connection check in Claude Tag's **Federated agent access** needs the gateway to accept a token for her **Control subject** with a 2xx status, and the sample gateway has to be told about that subject.

The fix goes in `config.yaml`. Mei adds the **Control subject** as an entry under `principals` and gives that entry this setting:

```yaml
allowed_services: []
```

The control-subject entry must contain her real organization ID. With the entry in place, she runs the check again from the **Connect a gateway** dialog.